**Q: Can skill-creator optimize a skill's description in Cowork? And when?**

It should work. The skill-creator skill in the anthropics/claude-plugins-official repository says that description optimization, handled by `run_loop.py` / `run_eval.py`, should run fine in Cowork. Cowork has no browser or display, but the process doesn't need one, since it uses `claude -p` via subprocess. Description optimization improves the description field in a skill's SKILL.md frontmatter so that the skill triggers more accurately.

On timing, the skill tells Claude to save this step for late in the process. Claude should wait until the skill is fully finished and the user agrees that it's in good shape.